While fuzzing a colleague's MCP server, a QA tester sends this header and sees the tool run anyway, because the decoder skipped the stray symbols:

```http
Mcp-Param-Text: =?base64?SGVs!!!bG8=?=
```

That result is a bug to file. SEP-2243 (created 2026-02-04, Final) defines how the Model Context Protocol's Streamable HTTP transport carries body values in headers, using a `=?base64?` prefix and `?=` suffix for encoded ones. When the wrapper holds characters that are invalid in Base64, like the three exclamation marks here, the server MUST reject the request with HTTP 400 and the `HeaderMismatch` error code. The tester should expect `-32020` from a server following the current MCP specification; the SEP's own text shows the older `-32001`. If a gateway or other intermediary sits in front, it MAY return the 400 status code first, but that is optional.